**An expected duration over about 10 minutes raises an error in Python**

Expected duration matters for non-streaming calls made with the Anthropic Python SDK. Once a request to the Claude API looks likely to run beyond roughly 10 minutes, the SDK raises an exception. A developer can disable the error by passing `stream=True`, by setting `timeout` on the `Anthropic` client, or by overriding `timeout` for that request, for example with `client.with_options(timeout=...)`. The exception in question is Python's `ValueError`.